Research group members who run long analyses or need more capacity than a free Standard seat provides can get 5x more usage (extra usage limits apply) and higher limits for long-running analyses, on top of all Standard features. The cost is $15 a month under promotional pricing, down from the regular $100 a month. Anthropic offers this as the Premium seat on the Claude Team plan for scientists.